**My parser skips the first content block because that's "always the thinking." Now some replies from Claude Sonnet 5.6 go missing. Bug?**

The bug is in the parser's assumption. When thinking is on, a Messages API response can include `thinking` content blocks ahead of its `text` blocks, but they aren't guaranteed. Claude Sonnet 5.6 uses adaptive thinking, in which Claude can skip thinking for a request that doesn't need it. Such a response has no `thinking` block, so skipping the first block can throw away the answer. Select blocks by `type` instead of position, as this Python SDK code does:

```python
import anthropic

response = anthropic.Anthropic().messages.create(
    model="claude-sonnet-5-6",
    max_tokens=1024,
    messages=[{"role": "user", "content": "Hello, Claude"}],
)
print(next(block.text for block in response.content if block.type == "text"))
```